**`client.messages.parse()` versus `transform_schema()` in Python**

Both of these Python SDK tools involve a transformed schema, meaning one whose unsupported constraints have been moved into field descriptions for Claude's structured outputs. They differ in what follows. `client.messages.parse()` sends the transformed schema to the API. `transform_schema()` sends nothing and returns the schema to the caller, who may edit it first.

```python
from anthropic import transform_schema

schema = transform_schema(raw_schema)  # returned, not sent
# edit schema here if needed, then pass it in output_config
```